# Five mistaken assumptions about Safety Cases API keys on Claude Platform

Each belief below concerns the Safety Cases API, a beta part of the Compliance API through which an organization's tools handle the Safety Cases that Anthropic sends it. Each one is wrong.

**"Our old Console Admin API key will pick up access once the API arrives."** Access depends on when the key is created. Only keys made while the API is available to the organization have it, and a key from before that point never gains it.

**"We can rehearse with a test organization's key."** Keys of a test organization don't receive Safety Cases API access.

**"A working key keeps working when we join a parent organization."** Console Admin API keys created before the join lose access and get 403 responses afterward. Creating another Console Admin API key restores access.

**"Any `read:org_audit` key can read our Safety Cases."** Where the API is available, such a key reads Safety Cases and Safety Notices only when its organization has a parent organization. Even then, it reads those of its own organization alone.

**"A key's reach over flagged messages always stops at its own organization."** In some organizations, keys with `read:org_audit` can read the flagged messages of Safety Cases, and keys with `read:compliance_user_data` can too. Some of those keys reach the flagged messages of all the organizations under their parent organization.